Nadia's team uses Claude through its AWS account. A colleague at another company sent her a script that lists past agent runs, but it points at `api.anthropic.com`, and she needs to know which address to put in its place.

On Claude Platform on AWS, the List Deployment Runs endpoint (Managed Agents beta) is called at a regional URL: `https://aws-external-anthropic.$AWS_REGION.api.aws/v1/deployment_runs`. The path `/v1/deployment_runs` is unchanged, while the host contains the AWS region. Authentication changes too, so the full call is:

```bash
curl https://aws-external-anthropic.$AWS_REGION.api.aws/v1/deployment_runs \
    -H 'anthropic-version: 2026-10-21' \
    -H 'anthropic-beta: managed-agents-2026-04-01' \
    --aws-sigv4 "aws:amz:$AWS_REGION:aws-external-anthropic" \
    --user "$AWS_ACCESS_KEY_ID:$AWS_SECRET_ACCESS_KEY" \
    -H "x-amz-security-token: $AWS_SESSION_TOKEN" \
    -H "anthropic-workspace-id: $ANTHROPIC_AWS_WORKSPACE_ID"
```

Nadia sets `AWS_REGION` once, and it fills both the hostname and the signing string.